# Runbook: a self-hosted Claude Managed Agents agent is making unwanted calls

Use this runbook when an agent in self-hosted Claude Managed Agents calls one of your custom tools (the tools whose calls your own application runs) in ways you don't want.

**1. Pause the agent.** Pausing was added to self-hosted Managed Agents on December 9, 2026. A single request interrupts the agent's running sessions and refuses new work until you unpause the agent. Keep watching afterward, because some work can continue during a pause.

**2. Inspect the tool's permission policy.** Custom tools gained permission policies on December 9, 2026. From that release on, API responses showed `always_allow` on any custom tool that had no policy set.

**3. Tighten the policy.** Two choices add a check:

- With `always_ask`, you approve each call yourself.
- With `auto`, the server checks each call.

Under either policy, your application must run only the calls that are allowed. Confirm that your tool executor honors that rule.

**4. Update `ant` before applying changes.** If you use the `ant` CLI, update it before your next `ant apply`. The update is needed because of the `always_allow` value in API responses.

**5. Review how the agent reaches MCP servers.** Workload authorization grants, part of agent identity, reached self-hosted Managed Agents in beta on December 9, 2026. With them, your server gets an OAuth access token for each agent, in place of a token that you supply, and agents can call MCP servers that an authorization server protects. Note which kind of token this agent uses.

**6. Unpause the agent** once the changes are in place, since it accepts no new work until then.